A consistency proof from the Access Transparency transparency log (beta) always extends to the latest published checkpoint, the newest signed statement committing to the log's entries. The proof comes from `GET /v1/compliance/transparency_log/consistency` in the Compliance API. That API never serves historical checkpoints, so storing each checkpoint you are served is your job.